**Q: I assume the tool names in the web fetch `except` and `only` lists are case-sensitive in the Anthropic Terraform provider. Is that correct?**

Yes. In the `anthropic_beta_agents` data source, the name is compared exactly, so upper and lower case letters are different. This holds for both lists under `items.tools.agent_toolset_20260401.configs`:

```
web_fetch.url_sources.server_tool_results.except.tools
web_fetch.url_sources.server_tool_results.only.tools
```

Every entry in either list has a single read-only attribute, `name`, a String that holds the name of the tool. The `except` list names the tools whose results do not contribute fetchable URLs, and the `only` list names the tools whose results do. Because of the exact comparison, a name that differs from the tool's name in capitalization alone is treated as a different name.